**Blocked in both the Console and the API when leaving our bucket. Same cause?**

*The Anthropic managed card won't let me pick it, and a colleague's API detach came back with a policy error. Coincidence?*

Both symptoms point to your organization's policy, which can stop a workspace from leaving its customer-owned bucket under Enterprise Frontier Safeguards (EFS, in beta). The remedy on either route is to change the policy before you touch the workspace.

In the Claude Console, an unselectable **Anthropic managed** card means you should first change the organization's policy for new workspaces. With the Admin API, the detach can return `workspace_policy_violation` in two situations: the policy requires customer-owned storage, or it requires Anthropic Human Review to be off. Find out which requirement your policy sets, change it, and then try the detach again.